Suppose projects carry a project tag whose key is `team`, and a report should show one row for each value of that tag. In Claude Platform's Usage and Cost Analytics API, the key goes inside the brackets and the word `claude_project` is left unchanged:

```
group_by[]=tags.claude_project[team]
```

When the goal is one row per project instead, the request sends `group_by[]=claude_project_id`. Both groupings belong to the beta feature whose header is `analytics-usage-cost-2026-08-24`.